**A new teammate can't get into our Claude setup on Google Cloud. Is that something Anthropic sorts out?**

*I've used the Claude API directly for years, and I'm used to Anthropic answering everything. This team is on Claude Models on Google Cloud (Anthropic managed).*

In this offering, access is Google Cloud's territory. Contact Google Cloud Support at https://cloud.google.com/support for problems with access or with your Google Cloud account. Claude Models on Google Cloud (Anthropic managed) is reached through your Google Cloud project, and you grant IAM roles on that project instead of creating API keys. For example, each identity that calls the service needs `roles/claude.user`, which is worth checking first. Anthropic Support handles Claude itself, including models, API errors, and rate limits.